**CSS-heavy pages and the content budget in Claude Code**

Pages loaded with CSS could use up the content budget before Claude Code got to their real text. Claude Code 2.1.105, released on April 13, 2026, addressed the problem by removing `<style>` and `<script>` contents from each fetched page. The tool that received this improvement was `WebFetch`.